**Q: Artifacts and projects created on claude.ai over a quarter: estimate or exact?**

Exact. In the `chat_metrics` object returned by `GET /v1/organizations/analytics/users`, both `distinct_artifacts_created_count` and `distinct_projects_created_count` are precise in date-range mode, which is the rollup you get by sending `starting_date` instead of `date`.

A creation belongs to exactly one day, so the per-day counts can never overlap. Adding them up across the window therefore gives the exact number of distinct artifacts or projects created in it. This differs from a field like `distinct_projects_used_count`, which is approximate over a range, with typical error under 2%. The endpoint is available on a Claude Enterprise plan and requires an API key with the `read:analytics` scope.